**Testing an MCP server without a full application**

A developer who builds a Model Context Protocol (MCP) server needs some way to check that its tools work before any application is connected to it. The Python MCP SDK covers this need with the MCP Inspector, a built-in tool that runs in the browser and lets the developer debug and test the server in real time.

Launching it takes two steps. The project's Python environment has to be active first, and the project's README gives the exact activation command. After that, the developer points the `mcp dev` command at the server file, here named `mcp_server.py`:

```bash
mcp dev mcp_server.py
```

The command brings up a development server and provides a local URL, typically on port 6277. Opening that address in a browser displays the inspector, where the server's tools can be run by hand.

The benefit lies in what the developer no longer has to build. Without an inspector, checking even basic functionality means wiring the server into a complete application first. The MCP Inspector removes that step, so development goes faster and is more reliable. A server with one simple tool gains some convenience from this, and as MCP servers become more complex the inspector turns into an essential part of the work.